Engineers at a mobile banking app company run Claude Code through the company's own LLM gateway by setting a custom `ANTHROPIC_BASE_URL`. The organization uses its own encryption key on Claude Platform, and the tooling lead assumes that the key also covers the operational data Claude Code reports.

In this setup it does not. When Claude Code connects through an LLM gateway or proxy, meaning a custom `ANTHROPIC_BASE_URL`, customer-managed encryption keys (CMEK) do not apply to Claude Code's operational telemetry. To turn that telemetry off, set the `DISABLE_TELEMETRY` environment variable to `1`:

```bash
export DISABLE_TELEMETRY=1
```

The tooling lead can set this variable in the same environments where the custom `ANTHROPIC_BASE_URL` is configured, so that Claude Code runs through the gateway with this telemetry off.